An engineering lead at an events company writes one long request that mixes meeting creation, login tokens and notifications. She wonders how a request that touches several Zoom products gets sorted, and whether she should expect a round of questions before any work starts.

In the partner-built Zoom plugin for Claude (in Anthropic's knowledge-work-plugins repository), the `zoom-general` skill serves as the classifier and chaining layer for complex developer queries. It lays out four steps:

1. Detect product signals in the query.
2. Pick one primary skill.
3. Attach secondary skills for auth, events or deployment edges.
4. Ask one short clarifying question, and only when two routes match with similar confidence.

Under this design her request gets a single primary skill with supporting skills chained behind it. A question comes back only if two routes fit about equally well, and then it is one short question.